A one-page screening result, based on key deal metrics and a pass/fail framework, is what a fund gets when inbound confidential information memorandums (CIMs), teasers, and broker materials are checked against its investment criteria. Designed to do this check quickly, the responsible skill in Claude's Private Equity plugin is `deal-screening`.